**Can I reuse our old token measurements when migrating to Claude Fable 5.2?**

*We have a spreadsheet of prompt sizes from Claude Sonnet 4.6. I was planning to use it for cost projections and to check that everything fits the context window.*

Don't rely on it for either purpose. Counts taken on a model before Claude Opus 4.7, such as Claude Sonnet 4.6, come from a different tokenizer than the one in Claude Fable 5, 5.1, and 5.2 and Claude Mythos 5, 5.1, and 5.2, where prompts count roughly 30 percent higher. Run your prompts through the Claude API's token counting endpoint again, setting `model` to the ID you will deploy, here `"claude-fable-5-2"`. Base both the cost estimate and the context window check on those new `input_tokens` values.